Tomás, a maintenance planner, was added as an Editor on a repair schedule that a colleague made with Claude. He can enter dates and leave comments, but he can't alter the layout. "New artifact" is also grayed out, with the tooltip "Contact your admin to request access to this feature."

These signs point to a custom role without the Artifacts capability on a Claude Enterprise plan. Users without it can't create, edit, publish, or share artifacts, and they may see the grayed-out button on the web and in Claude Desktop. They can still open artifacts shared with them, comment, and change their data at the sharing level they were given, up to Contributor. Someone shared as an Editor gets Contributor access at most, which allows using, saving entries, and commenting.

To edit the schedule itself, Tomás asks his admin to add the Artifacts capability to his role.